All outbound traffic at a school district passes through a gateway server, so its timetable-explainer tool keeps that address in a settings object whose type was borrowed from the Claude SDK. The import breaks on upgrading to the `anthropic` Python SDK 1.x.

Version 1.x removed the proxy type re-exports: `anthropic.ProxiesTypes` and `ProxiesDict` from `anthropic._types` no longer exist. Code that referred to them uses `httpx2.Proxy`, from the `httpx` fork that the SDK now relies on, or simply a proxy URL string. For a single address, the string is enough:

```python
from anthropic import Anthropic, DefaultHttpxClient

proxy_url: str = "http://proxy.example"

client = Anthropic(http_client=DefaultHttpxClient(proxy=proxy_url))
```

`DefaultHttpxClient` is unchanged in 1.x and already based on `httpx2`, so this version needs no direct `httpx2` import.